The Claude Team and Enterprise plans handle data the same way by default. Neither trains models on the organization's data by default, both have the same default privacy, and both carry the same security certifications: SOC 2, ISO 27001 and ISO 42001. One exception applies to training on either plan: a conversation that a staff member rates with thumbs-up or thumbs-down is submitted as feedback and may be used to improve Claude, a setting that Owners can turn on or off.